**Q: How does the enterprise-search `search` skill decide which results go first?**

It gives Claude four ranking factors. Relevance is how well a result matches the query intent, meaning what the user is looking for. Freshness applies to status and decision queries, where more recent results rank higher. Authority weighs the kind of source that a result came from, such as an official doc or a chat message, and its order depends on the type of question. Completeness favors results with more context. These factors appear in step five of the `search` skill in Anthropic's enterprise-search plugin, "Rank and Deduplicate Results". Under the freshness factor, a question about a project's status puts a recent result ahead of an older one.